**The "JSON config (redacted)" export**

"JSON config (redacted)" was an export that Claude Desktop v4.23118.0 (2026-11-05) added to Setup on managed devices in third-party deployments. Its purpose was importing into the Admin Console. The export masked the values of API key, token and header settings. URLs, arguments and text fields should be checked before the file is shared.